**Just installed `regulatory-legal` from claude-for-legal. Which command sets it up, and will I ever need it again?**

Run the plugin's `cold-start-interview` skill:

```
/regulatory-legal:cold-start-interview
```

The skill, part of the anthropics/claude-for-legal repository on GitHub, is meant for three occasions. The first is a fresh install, when it interviews you to build a regulator watchlist, index your policies and learn your materiality threshold. The second is reconfiguring, for which you add `--redo`. The third is re-checking which of your connectors are actually responding, for which you add `--check-integrations`:

```
/regulatory-legal:cold-start-interview --redo
/regulatory-legal:cold-start-interview --check-integrations
```